Nine measurable frameworks and 7 character voices add up to 16 writing-style skills intended for AI agents. The frameworks are the larger share of the set, outnumbering the voices by two. That 9-and-7 split is how the Claude marketplace listing describes the contents of the plugin called Writing Skills.